The end of the retention period in Enterprise Frontier Safeguards (EFS, beta) doesn't clear every piece of Sealed Safety Data from an Amazon S3 bucket on Claude Platform. That period lasts up to 28 days after the request is sent. Anthropic deletes an object from the bucket once everything in it is past the period, but old versions and some objects stay longer. Sealed Safety Data consists of prompts, responses, and model reasoning, encrypted in Anthropic's format.